**New analyst here. A company I follow reports soon. How would I ask Claude's S&P Global plugin to get me ready, and what would the result cover?**

A short request is what the plugin's Claude Marketplace listing shows. Its example for previewing earnings before they are released is "Prep me for Salesforce's Q3 earnings". According to the listing, the S&P Global plugin answers that prompt with a research report covering four areas: recent performance, the competitor landscape, consensus estimates and key themes to watch. The report is sourced from S&P Capital IQ. Earnings call previews are one of the plugin's skills, along with company tear sheets and industry transaction summaries.